A developer notices that her shell already exports `ANTHROPIC_FOUNDRY_RESOURCE` from her Claude Code setup. She assumes that `ant`, the official Claude Platform CLI, will therefore send its requests to her company's Microsoft resource, but it doesn't.

That variable alone doesn't select Claude in Microsoft Foundry, because a Claude Code setup can export it with no key or token alongside. The `ant` CLI chooses Foundry when it receives a Foundry key, a Foundry token or the `--foundry-resource` flag. Adding a key from the Foundry portal solves her problem:

```sh
export ANTHROPIC_FOUNDRY_API_KEY=...
ant auth status
```

The status command shows which credentials are active. Foundry is still passed over if `ANTHROPIC_API_KEY`, an auth token, a profile named with `--profile`, Google Cloud settings or AWS settings are present, since those take precedence.